Priya runs a small events team, and Claude has just built her a one-off page that organized speaker notes for a planning meeting. The meeting is over, she won't open the page again, and she wonders whether to simply throw it out.

Kevin Martin's article "How the Claude Code team uses Artifacts" (December 16, 2026) calls this an ephemeral artifact: something Claude makes that is useful for a short period and isn't maintained. His advice is to check, before letting it go, whether the prompt or the layout is worth keeping. The reason he gives is that several of his team's artifacts had a limited shelf life, yet parts of them were kept for later reuse. Priya can reread the request she typed and look at how the page was arranged, save whichever would help with the next meeting, and discard the rest.